**The `architecture` skill in Anthropic's Engineering plugin**

An Architecture Decision Record, or ADR, is a document that sets down one design decision along with its context, the options weighed and the consequences. Anthropic's Engineering plugin, published in the anthropics/knowledge-work-plugins repository on GitHub, includes a skill for this work. The skill is named `architecture`, its file is engineering/skills/architecture/SKILL.md, and its job is either to create an ADR or to evaluate a system design. It is invoked as a slash command:

```
/architecture $ARGUMENTS
```

The argument hint, "<decision or system to design>", indicates what belongs after the command.

The skill's description lists four occasions for using it. The first is a choice between technologies, with Kafka vs SQS as the example. The second is documenting a design decision with its trade-offs and consequences. The third is reviewing a system design proposal, and the fourth is designing a new component from requirements and constraints.

Three modes cover that range, and each comes with a sample prompt. Creating an ADR is illustrated by "Should we use Kafka or SQS for our event bus?" Evaluating a design is illustrated by "Review this microservices proposal". The system design mode is illustrated by "Design the notification system for our app".

For detailed frameworks, `architecture` refers the reader to a separate skill named `system-design`. That skill is the one it names for requirements gathering, scalability analysis and trade-off evaluation.